The `elicitation` capability is how a Model Context Protocol (MCP) client announces that it supports elicitation, the mechanism servers use to request input from users. Under proposal SEP-1036 (created 2025-07-22, Final), such clients MUST declare it during initialization and MUST support at least one mode, `form` (in-band) or `url` (out-of-band). A client that supports both modes declares:

```json
{
  "capabilities": {
    "elicitation": {
      "form": {},
      "url": {}
    }
  }
}
```

The current MCP specification holds the authoritative requirements.